**`block_binding.prefix_mismatch_behavior`**

`block_binding.prefix_mismatch_behavior` is the Claude API setting that controls what happens when a replayed `thinking` block fails the prefix check because the conversation before it was edited. It sits under the request's `thinking` object, takes `"error"` or `"drop_block"`, and is sent with the `thinking-binding-controls-2026-08-01` beta. This spelling is the only documented one, and production code should use it exactly. The fragment omits the other `thinking` fields:

```json
{"thinking": {"block_binding": {"prefix_mismatch_behavior": "error"}}}
```